An auction house generates catalog descriptions for antique tools and weapons with Claude. Bogdan is adding a backup model for declined items, and he assumes that a request accepted by the first model will pass on the second, since it is only a retry.

The second model does not exempt a retry from its checks. When an app catches a refusal (a response with `stop_reason: "refusal"`) and sends the request to another Claude model, that model validates it as usual. The settings in the request therefore have to fit the model that receives it.

Before shipping, Bogdan goes through his request settings against each model on his list, for instance `claude-haiku-5-5` followed by `claude-sonnet-5-5`. The refusals and fallback documentation has a list titled "Settings to change in your own retry" that shows what to check.